**The name says "Workflow Builder," so I assume the Workflow Builder for GoHighLevel plugin can only touch workflows. Correct?**

No. The plugin's listing in the Claude marketplace says that users get all MakeBox tools for GoHighLevel, "not only workflows." It counts more than 700 actions, covering contacts, conversations, calendars, deals, invoices, emails, social posts, AI agents and more. Workflow Builder for GoHighLevel includes one connector, named Makebox Ghl, which connects to mcp.makebox.ai. For work outside workflows, the plugin has a skill called more-gohighlevel-tools, which reads or changes other parts of GoHighLevel. The figure of more than 700 actions is the listing's own claim.